**Capabilities of the JupiterOne connector for Claude**

The JupiterOne connector lets Claude users work with their JupiterOne asset graph in natural language. Its marketplace listing names these activities:

- running J1QL queries against the asset inventory
- exploring entity types
- triaging active alerts
- creating and evaluating detection rules
- reviewing integration ingestion status
- building dashboards

J1QL is the kind of query that the connector runs against the inventory, through its `execute-j1ql-query` tool.